**Streaming versus non-streaming for long-running work in the Anthropic Java SDK**

Streaming delivers a Claude API response in pieces as it is produced, and it is the mode to consider in the Anthropic Java SDK when a request will run for a long time. The alternative carries a network risk. A non-streaming request with a large `maxTokens` value can leave its connection idle, and some networks drop idle connections after a certain period. When that happens, the request can fail or time out before any response from Anthropic reaches the application.